Hannah, a freelance journalist, knows roughly which topics she wants looked up for a story on local housing. What wears her down is typing the queries, opening results, and reading through them. She wants to keep control of the direction while handing off the legwork.

Claude's web search feature is helpful in exactly this case, when a person wants to steer Claude more. The work is split in two. Hannah tells Claude generally what to search for, and Claude handles the process of actually running the web searches and analyzing the results.

With web search enabled, she might write, "Look for recent news headlines about rents in my city, and tell me what they say." She chooses the subject, and she doesn't need to craft each search herself. Web search remains best suited to straightforward, factual queries answerable in one or two tool calls.